**Q: Two jobs: fix a flaky login test, and post a dependency report every Monday. Make a Claude Code project for these?**

Neither one calls for a project. Claude Code Projects (public beta) is meant for a goal that outlasts one session and keeps producing tasks.

"Fix the flaky login test" is one task that fits in a session, so start a cloud session yourself. "Post a dependency report every Monday" is one task that repeats on a schedule with no conversation around it, so create a cloud scheduled task on its own. Usage is worth keeping in mind too: a project draws down your plan faster than a single session does.